**First project using Claude for legal summaries. What planning should be done before I write any code?**

Settle three questions, in order. First, decide whether Claude suits the job. Signs that it does include a large volume of documents, a need for metadata extraction, standardized summaries, precise citations or faster legal research. Second, determine which details the summary should extract. A document has no single correct summary, so name the information you want, such as the parties, term and rent in a sublease agreement. Third, establish success criteria, such as factual correctness, legal precision and readability, because summary quality is subjective and seldom has an objective metric. With those three settled, you can begin building the application.